Suppose an analyst wants the summaries from a long task to end up in a specific reports folder on their workstation. In Claude Desktop on Claude for Government, the analyst attaches that reports folder to the task and also tells Claude to save the files in it. The mode that accepts attached folders in this way is Cowork, which is built for longer tasks with a local workspace folder.